No hole appears in the history of Anthropic personnel access just because an organization had its Compliance API disabled for a while. Anthropic went on recording each event during that time, although nobody in the organization could retrieve it. Re-enabling the Compliance API makes the Activity Feed return those events. Recording and reading are independent in Access Transparency, the feature that produces `anthropic_access` activities.